**Permissions in Claude Code: scope and one exception**

Permissions control which tools Claude Code can use and which files or domains it can access. They apply to Bash, Read, Edit, WebFetch, MCP and other tools. A deny rule refuses an action and an ask rule requires approval for it, but these rules have one limit. Neither type can block the `EndConversation` tool while any other tool remains.